The Content Mapping Workflow is a four-step procedure in the Content Mapping Reference, a file of the pitch-deck skill in the Pitch Agent plugin of Anthropic's anthropics/financial-services repository. Step 1 inventories the source data. Step 2 matches that data to the sections of the pitch deck template. Step 3 identifies gaps between the data and the template. Step 4 resolves those gaps, and it is meant to happen before the template is populated.